An event-planning agent carries definitions for venue search, catering quotes, ticketing, seating charts and vendor messaging, along with pages of procedure for each kind of event. A typical request uses one tool and one procedure, yet everything goes to Claude every time, and the developer has begun hand-picking subsets with keyword rules.

Claude Platform has features that defer these input tokens. Tool search keeps deferred tool definitions out of the model's context until Claude loads the ones it needs. Skills do the same for instructions, which suits the per-event procedures. Both reduce what the model reads up front, and uncached input tokens add to time to first token on every call.

Deferring can add a call or add tokens elsewhere, so an eval decides whether it stays. The switch edits `system` or `tools` and should be made between conversations.